**Q: I assume Claude reads all the instruction files in the clinical-trial-protocol skill at startup, so that it knows the whole plan. Is that how it works?**

No, the skill asks for the opposite. The clinical-trial-protocol skill in Anthropic's anthropics/healthcare repository tells Claude to load its subskill files, the markdown files with each step's instructions, on demand. Its wording is: "Do NOT read subskill files in advance. Only read them at the moment of execution." When a step is ready to run, Claude is to read that step's file and execute all instructions within it. For instance, `references/03-protocol-intervention.md` is read only when Step 3 executes. The skill's stated reason is that pre-reading all subskills wastes context and memory.